**Q: Does disconnecting an app from Claude affect data in my iOS Home Screen widget?**

It can erase it. A widget made with Claude for iOS (beta on Pro, Max, and Ultra) loses the counts, lists, and other things you entered in three app-related cases:

- You disconnect or turn off an app the widget uses.
- You take back the widget's access to an app.
- You disconnect or turn off an app that the widget's scheduled task uses, but only if Claude listed that app in the widget.

In the third case, if Claude didn't list the app in the widget, the disconnect doesn't trigger the loss. Entered data is stored on the device and isn't in backups, so what's lost can't be restored from one.